**I added `bitbucket.org` to the sandbox's allowed domains in Claude Code, but Bitbucket's SSH host still isn't matched. I assumed subdomains were included. What's going on?**

Subdomains aren't included. In `sandbox.network.allowedDomains`, which pre-allows outbound traffic from sandboxed commands, an entry with no wildcard matches only the exact host it names. Bitbucket Cloud's SSH host is `ssh.bitbucket.org`, a different name, so `bitbucket.org` doesn't match it.

Covering a domain together with its subdomains takes two entries, the plain name and a wildcard, following the pattern `example.com` plus `*.example.com`. For Bitbucket that looks like this:

```json
{
  "sandbox": {
    "network": {
      "allowedDomains": ["bitbucket.org", "*.bitbucket.org"]
    }
  }
}
```